Most steps of a database-migration agent are routine renames, but now and then a tangled foreign-key problem deserves more work from Claude. The developer raises the top-level `effort` setting for those requests and lowers it afterward, then sees cost spikes at each switch.

Changing `effort` at the top level of a Claude API request invalidates the prompt cache, so the affected prefix is written again instead of read. Per-message effort makes the change in a message and keeps the cache.

Anthropic compared the two on a cached conversation of about 100,000 tokens, using Claude Fable 5.1, Claude Opus 5.5 and Claude Sonnet 5.5 on the Messages API. The top-level change cost 20 to 40 times as much as the in-message change: up to $1.02 USD versus up to $0.026 USD.

Per-message effort is in beta, so the developer should confirm that the agent's model supports it before moving the switch into a message.